# Review of a Draft MCP Member Nomination

A Member of the Model Context Protocol (MCP) project drafted this nomination and asked a colleague to check it against the Contributor Ladder, which sets what each project role requires.

> Nominee: Tomas. Active for three weeks, with one merged pull request and no other contributions. Sponsors: Ana and me, both Members at the same company. GitHub two-factor authentication: not enabled. Requesting approval tomorrow.

**Contributions.** The merged pull request meets the need for at least one merged pull request or accepted contribution. The role asks for several contributions in total, though, so one is not enough.

**Duration.** Three weeks falls below the minimum of 2-3 months of ongoing engagement. An exception would take Core Maintainer approval with the rationale in writing.

**Sponsors.** A pair of Members or Maintainers can sponsor a candidate only when they belong to different organizations. Replace one sponsor with someone from another organization, or ask a single Core Maintainer or Lead Maintainer, either of whom can sponsor alone.

**Account security.** Tomas has to turn on two-factor authentication on GitHub.

**Approval date.** Tomorrow is too early. Members are approved by no-objection, and existing Members have 7 days from the nomination to object.

The drafter replied that the different-organizations rule seemed strict and asked how it could be rewritten. The reviewer answered that the ladder, which covers the roles from Contributor through Lead Maintainer as well as Community Moderator, was adopted by SEP-2148, a Specification Enhancement Proposal, and that changing it takes a Process SEP. The reviewer added that even a complete nomination is no entitlement, because advancement is discretionary.